Launch day is close for a food bank's volunteer-scheduling agent, and its lone developer has no security reviewer to call. She wants an audit that points out problems without touching her configuration.

The Claude API skill that ships with Claude Code includes a command for Claude Managed Agents (beta). It checks an agent, its environments and its vaults against Anthropic's secure deployment guide:

```text
/claude-api managed-agents-secure
```

Two steps come first: update Claude Code, and set up the `ant` CLI for the agent's workspace.

The command changes nothing. Its report names each setting to change along with the recommended value, and it lists the questions only she can answer. Making the changes is left to her.